**Tutorial: sending a first Claude request to a test server**

By the end of this tutorial, a short Python script will send a Messages API request to a server of your choosing, through a proxy, and print the reply text. It uses the Anthropic Python SDK, installed with `pip install anthropic`.

**Choose the destination.** The base URL is the address to which the SDK sends its requests. Two ways exist to change it: the `base_url` argument of `Anthropic(...)`, and the `ANTHROPIC_BASE_URL` environment variable. The script below uses the argument.

**Choose the route.** A proxy is configured on an HTTP client object. Import `DefaultHttpxClient` from `anthropic`, give it a `proxy` URL, and hand it over as `http_client`. One constructor call can take `base_url` and `http_client` together.

**Build the request.** Three arguments make up a simple call: the `model` name, a `max_tokens` value, and `messages`, a list of role/content dictionaries.

```python
from anthropic import Anthropic, DefaultHttpxClient

client = Anthropic(
    base_url="http://my.test.server.example.com:8083",
    http_client=DefaultHttpxClient(proxy="http://my.test.proxy.example.com"),
)

response = client.messages.create(
    model="claude-opus-5-6",
    max_tokens=16000,
    messages=[
        {"role": "user", "content": "What is the capital of France?"}
    ]
)
for block in response.content:
    if block.type == "text":
        print(block.text)
```

**Read the reply.** The closing loop visits each block in `response.content` and touches `block.text` only when `block.type == "text"`.

**Vary it.** Replace both example hosts with your own. Then delete the `base_url` line, export `ANTHROPIC_BASE_URL` with the same address, and run the script a second time to reach the server through the environment variable.